Step 7 of the funding-digest skill, part of the S&P Global partner-built plugin in the anthropics/financial-services GitHub repository, is the step where Claude builds the PowerPoint briefing. Claude is told to read two files before creating anything: `/mnt/skills/public/pptx/SKILL.md` and `/mnt/skills/public/pptx/pptxgenjs.md`. It then creates a single-slide PowerPoint with the `pptxgenjs` library. The skill asks for a slide that is information-dense but visually clean, and it sums up the target look as "executive dashboard" and not "wall of text."